**Allo plugin: any tools for notes?**

There are five, split across two kinds of note. Allo is a Claude marketplace plugin for SMS, call transcripts and recordings, and CRM (customer relationship management) contacts and deals. Its listing names these tools for contact notes:

```
allo_create_contact_note
allo_delete_contact_note
```

For conversation notes, it names three:

```
allo_create_conversation_note
allo_get_conversation_note
allo_delete_conversation_note
```

Both kinds have a create tool and a delete tool. The extra name in the conversation group is the get tool, `allo_get_conversation_note`. All five note tools carry the `allo_` prefix that the plugin's other listed tools use.